**What "The AI-native SDLC playbook" draws on**

"The AI-native SDLC playbook" is a guide published on claude.com on August 21, 2026, about transforming the software development lifecycle (SDLC) with AI, stage by stage. By its own description, it consolidated many of the real best practices that Anthropic's Applied AI team executes daily for its customers. The wording is "many of" those practices, so the guide does not claim to cover all of them.